**Why the server object is missing from the report**

Hannah runs a tool server inside her Python tutoring app. In a health check, she tried to pull the live server object back out of the reported settings and got a `KeyError` on `instance`.

This is expected in the Python Agent SDK. An in-process MCP server is configured with `McpSdkServerConfig`, which holds `type`, `name` and `instance`. When `get_mcp_status()` reports that server's config, however, it uses `McpSdkServerConfigStatus`, the serializable form. That form keeps only `type` (`"sdk"`) and `name` (a string) and omits the in-process `instance`.

```python
# Reported config for an in-process server
{"type": "sdk", "name": "tutor-tools"}
```

To reach the object, Hannah keeps her own reference from when she set the server up and matches it to the report by `name`.